An adoption dashboard for Claude Enterprise needs figures on which plugins and skills members actually rely on and how frequently, possibly including plugins published by Anthropic. The Plugins API is the wrong feed for it: that API manages and lists the organization's plugins, and Anthropic-published plugins fall outside its inventory. Usage reporting, for those plugins as well as the organization's own, comes from the Analytics APIs.